**Using the Admin API from an SDK or the CLI**

*Hi all! I remember hearing that admin-type endpoints on Claude Platform are raw HTTP only. I'd love to handle invites and keys in our onboarding tool without hand-writing requests. Am I stuck with curl?*

You are not stuck with it. The Admin API is how an organization is managed on Claude Platform, and you can work with it through an SDK or through the CLI. Members, invites and keys all fall within its scope, so the invite and key steps in your onboarding tool are covered. What you heard may have been about the legacy `usage_report` and `cost_report` endpoints: those two really are curl-only and absent from the SDKs.